**How do I get local results from Claude's web search?**

*My users ask things like "what's on nearby this weekend." Can I tell the web search tool roughly where someone is? I don't always know their city.*

Yes, add the `user_location` parameter to the web search tool, and results are localized to that place. Its `type` must be `approximate`. Beyond that you need at least one of `city`, `region`, `country` or `timezone`, so a missing city is fine as long as you supply another of the four. Here is a Messages API tool definition with all of them filled in:

```json
{
  "type": "web_search_20250305",
  "name": "web_search",
  "user_location": {
    "type": "approximate",
    "city": "San Francisco",
    "region": "California",
    "country": "US",
    "timezone": "America/Los_Angeles"
  }
}
```